Two teams at a furniture retailer share one snippet for sending Claude login values server-first. One app is registered as a confidential client and the other as a public client, and they disagree about whether two of the JSON fields belong.

Both are right for their own app. The snippet is a pushed authorization request to `https://auth.claude.com/v1/oauth/par` in Sign in with Claude (beta). A back end proves its identity there with two body fields:

```python
"client_assertion_type": JWT_BEARER,
"client_assertion": client_assertion(),
```

`JWT_BEARER` is a constant holding the assertion type. `client_assertion()` is a helper that reads the file named in the `CLIENT_ASSERTION_FILE` environment variable. That file holds a short-lived JWT from the app's identity provider, whose `aud` claim must be the **Expected audience** on the **Client authentication** tab.

A public client has no assertion, so it drops both fields and the helper. An app with a client secret sends `client_secret` in their place.